Batching holds an unusual position among Claude API cost levers. It is classed as a free win, a change that lowers the bill without lowering output quality, yet it adds more latency than any other cost lever. The "free" label refers to quality only and makes no promise about response time. A second source of delay is re-running failed tasks at a higher effort setting. Where an application is judged on speed as well as spend, the results of a cost change should be reported in seconds alongside dollars.